**Q: On Bitbucket, Claude Code's `/ship` jumped to the review, committed nothing, and never explained. Why?**

On GitLab, Bitbucket, or Azure DevOps, when `/ship` goes to the review, commits nothing, and shows no `/ship didn't commit or push` message, push the branch yourself. Causes include:

* A Claude Code version before v2.1.348.
* A self-hosted server whose web API Claude Code can't use, or one for which you answered **No** or **Not now** to the question about your server.
* A new branch, when the clone has more than one remote or your network settings block the host.
* A session with a limited watch (a watch is Claude's follow-up work on the request), such as one that uses a Claude API key or Amazon Bedrock.